**Claude apps gateway's built-in model catalog and AWS regions**

The built-in model catalog of Claude apps gateway resolves to `us.anthropic.*` inference profiles on Amazon Bedrock. The AWS walkthrough relies on that catalog, and its IAM policy grants those same ARNs, for example:

```text
arn:aws:bedrock:${AWS_REGION}:${ACCOUNT_ID}:inference-profile/us.anthropic.*
```

For that reason, pick a US region where Bedrock serves the Claude models your Claude Code users need. A non-US region takes two changes: add a `models:` block with that geography's inference-profile IDs, and change the ARN prefix in the IAM policy to match.